# Questions and Answers: Clio and Publicly Shared Usage Insights

**Why does Anthropic analyze usage data?**
Anthropic seeks to understand the real-world impacts of AI systems and the usage patterns of its products. It does so through analysis that is aggregated and privacy-preserving, maintaining user privacy and the confidentiality of sensitive information. Clio, a system for identifying trends and behaviors in usage, is one example of that work.

**Can insights about usage leave Anthropic?**
Yes. Anthropic may share insights about how its AI systems are being used with external audiences or with the public. What it shares is aggregate and privacy-preserving.

**What keeps such an insight from pointing to one person?**
Clio implements aggregation thresholds, which are requirements that each insight represent a meaningful diversity of users and inputs. This guards against identification of an individual's specific usage patterns.

**Are small groups of customers protected too?**
They are, when Clio is used for research or to analyze product usage in aggregate. In those uses, Clio applies several privacy safeguards, among them minimum aggregation thresholds and automated verification, to ensure that results do not reveal information about individuals or about small groups of customers.

**Do these answers cover every version of Clio?**
No. Anthropic uses a different version to improve its safety systems, and the results of those runs can be linked back to individual accounts under strict access controls.

**Where are the technical details?**
They are in Anthropic's Clio research paper, which gives detailed information on the architecture and on the privacy evaluations. The paper also describes the version used to improve safety systems.